Andre records coding screencasts, and the hints that appear while Claude Code is working distract his viewers, so he crops them out in editing. When he writes the video notes, he also struggles to remember which model produced which answer after switching mid-session.

Claude Code 1.0.112 (September 12, 2025) helped with both. It added the `spinnerTipsEnabled` setting to disable spinner tips, the hints shown with the activity spinner, so Andre can turn them off through that setting. It also made transcript mode show the model used to generate each assistant message, which gives him the attribution for his notes.

Transcript mode opened with Ctrl+R in that release, and version 1.0.113 (September 13, 2025) moved the toggle to Ctrl+O the next day.